**Planning an agent deployment with Anthropic's "Zero Trust for AI agents" guide**

A team preparing to run autonomous AI agents can use the structure of Anthropic's May 27, 2026 guide as a planning sequence. Zero Trust here means trusting nothing, verifying everything, and assuming a breach has already happened.

1. **Account for both exposures.** Anthropic says AI acceleration affects agent deployments twice. The infrastructure hosting the agents is open to AI-accelerated offense just as the rest of the estate is, and the agents add autonomy of their own because they interpret goals, choose tools, and carry out multi-step operations.

2. **Review what is unique to agentic systems.** Tool access, autonomous decision-making, context persistence, and multi-agent coordination are among the considerations the guide treats.

3. **Check the design against current threats.** The guide's threat landscape includes prompt injection, tool poisoning, identity and privilege abuse, memory poisoning, and supply chain attacks.

4. **Locate the organization in the tiers.** Foundation, Advanced, and Optimized are the three tiers of the guide's Zero Trust framework, and they map to organizational maturity and risk tolerance.

5. **Work through the implementation workflow.** It runs in eight phases and covers identity, access scoping, sandboxing, input and output controls, and memory safeguards.

6. **Build for breach from the start.** Anthropic forecasts that the best-positioned organizations will be those whose agent deployments are architected for breach from day one and whose fundamentals are strong enough that AI-assisted scanning turns up fewer bugs to begin with.